After getting a one-line parser working for her Claude Code plugin's settings file, a game developer wants more depth. She would like a fuller treatment of reading such files, and a closer look at how finished plugins use them.

The plugin-settings skill, in the plugin-dev toolkit of anthropics/claude-plugins-official, includes two reference files for detailed implementation patterns. For her first wish there is `references/parsing-techniques.md`, a complete guide to parsing YAML frontmatter (the structured block between the `---` lines) and markdown bodies (the text after it). For her second there is `references/real-world-examples.md`, a deep dive into the implementations of two plugins, multi-agent-swarm and ralph-loop.

The split follows how the toolkit's README describes its skills: progressive disclosure, with lean core documentation alongside detailed references, working examples and utility scripts.